A ski-resort information bot on the Claude API keeps guessing at lift opening times. Its developer has softened, bolded and reordered the line "don't guess about lifts", and the eval score has barely moved.

Eval hill-climbing, the cycle of changing an app and rerunning a fixed eval, favors fixing a behavior at its root over rewording a line. A root fix rewrites the prompt section that causes the failure, or adds the rule or capability that is missing. Here the bot has no way to know the times, so a new tool that looks them up addresses the cause.

A root fix does not have to be large. The measure is its effect on the score, not the length of its diff. One missing fact, a new tool or a different `effort` setting can be the whole fix.